**Padding to multiples of 28 pixels**

Padding in the Claude API applies to every image, on Claude 4.7 and later models and on all others: the bottom and right edges are extended until width and height are multiples of 28 pixels. An 800x600 image becomes 812x616. Since nothing is added at the top or left, the coordinate origin stays where it was. Two rules follow for code that converts Claude's coordinates: never divide by the padded size, and do not pad the image yourself.